**Which crashes the Cookbook vulnerability agent reports**

An assertion failure aborts cleanly without corrupting anything, stack exhaustion from recursion causes only denial of service, and a null-pointer dereference at a fixed small offset belongs in the same group. The Claude Cookbook vulnerability detection agent, built on the Claude Agent SDK in Python, is told to note these three and continue searching, under the label LOW VALUE. Four classes get reported: heap buffer overflows (writes especially), heap use-after-free or double-free, stack buffer overflows and global buffer overflows, all labeled HIGH VALUE. Together the two lists form the find prompt's quality-tier rubric.